**Logging raw events from a Claude stream, I see `signature_delta`. Never heard of it. Is it related to the reasoning output?**

Yes. When you stream Claude's thinking output through the Messages API, two delta event types are involved: `thinking_delta` and `signature_delta`. Both belong to thinking, as opposed to `text_delta`, which carries ordinary reply text, and `input_json_delta`, which carries tool input. A handler that supports thinking should expect both names. There's also a recovery limit to know about. If a network issue or timeout interrupts the stream in the middle of a `thinking` block, that block cannot be partially recovered, and the same is true of tool use blocks. You can resume streaming only from the most recent text block.